**Q: In the Zoom Video SDK for Web, is 720p quality represented by the number 720?**

No. The `VideoQuality` enum numbers its members from 0 to 4, and 720p is `Video_720P`, whose value is 3. The API reference in the partner-built Zoom plugin gives five levels in ascending order: 90p is 0, 180p is 1, 360p is 2, 720p is 3 and 1080p is 4. The resolution appears in the member's name, not in its numeric value. `VideoQuality` is also the type returned by the Stream method `getVideoMaxQuality()`, which reports the maximum video quality.

```typescript
enum VideoQuality {
  Video_90P = 0,
  Video_180P = 1,
  Video_360P = 2,
  Video_720P = 3,
  Video_1080P = 4
}
```